**Our LinkedIn conversion numbers don't match what we count as a business. Does the tracking check in the PaidSync.ai plugin just confirm the Insight Tag is installed?**

It goes further than that. The `linkedin-conversion-tracking-check` skill in LinkedIn Ads Skills by PaidSync.ai, listed in the Claude marketplace, checks that LinkedIn conversion tracking counts what the business counts, which is the mismatch you describe. Confirming that the Insight Tag is set up is one item, and the skill checks the Conversions API setup too. It also looks at the individual conversions, verifying that each one is enabled, has a type, has a value and is attached to the right campaigns.